How does Anthropic come to trust tokens from a company's Microsoft Entra tenant? An elevator-repair firm asks this while connecting its dispatch-note assistant, an Azure VM with a managed identity, to the Claude API. The answer in Workload Identity Federation is a federation issuer, and a four-field example covers it:

```json
{
  "name": "azure-prod-tenant",
  "issuer_url": "https://login.microsoftonline.com/<TENANT_ID>/v2.0",
  "jwks": { "type": "discovery" },
  "max_jwt_lifetime_seconds": 86400
}
```

The `issuer_url` is specific to the tenant and fits v2.0 tokens. Discovery mode works for `jwks` because Entra publishes an OpenID Connect (OIDC) discovery document at that URL. The `86400` admits managed identity tokens, which span up to 24 hours, and it leaves a leaked token exchangeable for longer. If the firm federates a second Entra tenant later, that tenant needs an issuer record of its own.